**Do I pass a JSON schema to `NewBetaToolFromJSONSchema`?**

*Going by the name, I expected to hand this Claude Go SDK function a schema document. I don't see a parameter for one. What am I missing?*

The schema is generated for you. In the Go SDK's tool runner (beta), which executes tools on Claude's request, the handler's input type is a struct carrying `json:` and `jsonschema:` tags, and the SDK reflects on that struct to produce the JSON schema. A tag such as `jsonschema:"required,description=First number"` marks a field required and describes it. Repeated `enum=` entries list the allowed values. A description may also sit in its own `jsonschema_description:"..."` tag, as on `Location` here:

```go
type GetWeatherInput struct {
	Location string `json:"location" jsonschema:"required" jsonschema_description:"The city and state, for example, San Francisco, CA"`
	Unit     string `json:"unit,omitempty" jsonschema:"enum=celsius,enum=fahrenheit,description=Temperature unit"`
}
```